"Offer process" is a Claude Academy use case for HR teams that work in Claude Cowork. It walks through producing an offer package for a hiring finalist, made up of three pieces: an email to the candidate, the offer fields filled in, and an HTML deck that is ready to screenshare. Claude Academy files it under HR and lists it as a 10-minute workflow.